**Case study: two change requests, two different answers (Claude Managed Agents beta, Python)**

An engineer ran a Claude Managed Agents session that mounted one GitHub repository, `https://github.com/org/frontend`. Two requests arrived on the same day. In the code, `client` is the Python SDK client, `agent` declares the GitHub MCP server, and `environment` already exists.

The first request was to replace the GitHub token. The existing session could absorb this in two steps: a lookup of the resource ID, then an update carrying the new token.

```python
repo_resource_id = client.beta.sessions.resources.list(session.id).data[0].id  # "sesrsc_01ABC..."

client.beta.sessions.resources.update(
    repo_resource_id,
    session_id=session.id,
    authorization_token="ghp_your_new_github_token",
)
```

The second request was to let the agent work with the backend code too. The existing session could not take it, since repositories stay attached for a session's whole lifetime and a different set calls for a new session. The engineer created one with both repositories, each entry holding its own mount path and its own `authorization_token`:

```python
session = client.beta.sessions.create(
    agent=agent.id,
    environment_id=environment.id,
    resources=[
        {
            "type": "github_repository",
            "url": "https://github.com/org/frontend",
            "mount_path": "/workspace/frontend",
            "authorization_token": "ghp_your_github_token",
        },
        {
            "type": "github_repository",
            "url": "https://github.com/org/backend",
            "mount_path": "/workspace/backend",
            "authorization_token": "ghp_your_github_token",
        },
    ],
)
```

The task went to the new session as plain text inside a `user.message` event. The GitHub MCP server lets the agent carry out the branch, commit and push that the text asks for.

```python
client.beta.sessions.events.send(
    session.id,
    events=[{
        "type": "user.message",
        "content": [{
            "type": "text",
            "text": "Fix the type error in src/utils.ts, commit it to a new branch, and push it.",
        }],
    }],
)
```